The Claude Help Center article "Track spend by cost code with project tags" is where a Claude Enterprise organization finds out whether it is eligible for the Admin API for project tags. That API is in beta and lets an organization's systems read and set labels, such as `cost_code`, on claude.ai projects for usage and cost reporting. The article's address is https://support.claude.com/en/articles/18251257-track-spend-by-cost-code-with-project-tags. An organization that turns out to be eligible has access without turning anything on.